Claude Cowork, the mode in which Claude works on tasks alongside you, is part of the Claude desktop app, but it can also run in the cloud. The cloud option is in beta and is available on eligible plans only. With it, users can start tasks and check on them from the web and from the Claude mobile app.